**The life of a Claude message batch, from submission to stored results**

Asynchronous processing separates the moment a request is sent from the moment its answer is read. Claude's Message Batches API works this way. A client posts a group of Messages API requests, called a batch, to `POST /v1/messages/batches`, and the answers are collected later. Requests handled this way cost 50% of standard prices.

Two clocks govern a batch. The first covers processing: most batches finish within 1 hour, and 24 hours is the maximum. The second covers retention: results stay available for 29 days, counted from the creation of the batch rather than from its completion. A batch that needed a full day to process has therefore already used one day of its retention window.

Results do not keep the sequence in which the requests were submitted. They can come back in any order, so the third result is not necessarily the answer to the third request. Every request carries a custom ID chosen by the developer, and in the Java SDK each result, a `MessageBatchIndividualResponse`, returns that ID from `customId()`. Code matches on this value and never on position.

Each result also reports how its own request ended. In Java, `result()` offers four accessors, each checked with `ifPresent`:

| Accessor | Outcome of the request |
|---|---|
| `succeeded()` | It produced a message |
| `errored()` | It failed with an error |
| `canceled()` | It was canceled |
| `expired()` | It expired and must be resubmitted |

Suppose a publisher batches 5,000 book descriptions for translation and uses each catalog number as the custom ID. The job that reads the results files every translation under its `customId()` and lists the expired catalog numbers so that they can be sent again.